**Using an environment that has no file in the repo**

Imagine a Managed Agents environment that someone set up in the Console, with no YAML describing it in your project. A deployment file still needs to name it, and there is no relative path to give. Write the environment's ID in the field, as in `environment_id: env_01...`; an agent in the same position is named by its `agent_01...` ID. The Anthropic CLI command `ant apply` accepts IDs for resources outside its files, and anything else in such a reference goes to the API unchanged.